Cleanup code for skills on Claude Platform has to decide what it is aiming at before it builds a URL. If the aim is a single version of `skill_abc123`, the path continues past the ID with `versions` and the version. If the aim is the skill, the path ends at the ID.

```http
# One version as the target
DELETE /v1/skills/skill_abc123/versions/{version}

# The skill as the target
DELETE /v1/skills/skill_abc123
```

The Skills API names the first request Delete Version and the second Delete Skill, and these are its two delete operations.